**Q: The container for the Long-Horizon Coding Agent Demo is an ordinary amd64 build, isn't it? And where does it get pushed?**

It isn't. The deployment steps in anthropics/riv2025-long-horizon-coding-agent-demo build the Docker image for `linux/arm64`. The image goes to ECR, one of the pieces of infrastructure that `make deploy-infra` deploys, and `make show-config` gives you the ECR URI. You log in using `aws ecr get-login-password`, then build, then push:

```bash
aws ecr get-login-password --region us-east-1 | docker login --username AWS --password-stdin <ECR_URI>
docker build --platform linux/arm64 -t <ECR_URI>:latest .
docker push <ECR_URI>:latest
```

Replace `<ECR_URI>` in all three commands with the value that `make show-config` reports. The image is tagged `latest`.